The consolidation pattern is the way a Claude Managed Agents client recovers session events that it missed while its Server-Sent Events (SSE) stream was down. It runs on every connection, the first one as well as each reconnection. The client opens the stream first, then fetches the session's event history to cover any gap. It yields the history events ahead of the stream events and uses the event ID to drop duplicates where the two overlap.